Route setters at a climbing gym type rough notes, and Claude turns them into wall cards. The developer's instructions ask for cards that are "punchy but informative", and setters disagree about whether the results match that phrase.

When output quality depends on seeing examples, an Agent Skill (instructions in a `SKILL.md` file that Claude reads when relevant) should use the examples pattern. The author supplies input/output pairs, just as in regular prompting. Pairs convey the desired style and level of detail to Claude more clearly than descriptions alone.

````markdown
## Wall card format

**Example 1:**
Input: yellow holds, overhang, big move near the top
Output:
```
Yellow, overhang. Save energy for the long reach near the top.
```

**Example 2:**
Input: green slab, tiny feet, good for beginners
Output:
```
Green, slab. Small footholds and slow moves. Beginner friendly.
```
````

These two pairs show the card's length, word order and tone directly, which the adjectives left open to interpretation.